**Q: Bedrock, Claude Opus 5.5, account opened October 2026. Will mismatched thinking blocks 400?**

If your account first used Claude on Amazon Bedrock on or after August 31, 2026, yes. For Claude Fable 5.1, Claude Opus 5.5, Claude Sonnet 5.5 and Claude Haiku 5.5 with `prefix_mismatch_behavior` unset, the preserved-thinking 400 applies on Bedrock and Google Cloud Vertex AI to accounts and projects whose first Claude use there falls on or after that date. The error comes when a replayed `thinking` block no longer matches the system prompt, tools and messages before it. Accounts and projects that started earlier are not guaranteed an exemption: they might or might not get the 400.